`skill` and `skill_category` are the resource names in the Zoom Contact Center Skills scopes, as listed in the granular OAuth scopes reference of the partner-built Zoom plugin for Claude. Each has read, write, update and delete scopes ending in `:admin`, for example `contact_center:write:skill_category:admin` for Create a skill category. List endpoints have separate scopes: `contact_center:read:list_skills:admin`, `contact_center:read:list_skill_categories:admin` and, for List users of a skill, `contact_center:read:list_skill_users:admin`.